A Gmail error in the middle of a run does not stop the outside counsel status drafts from being written. The failure gets logged, the remaining work continues in markdown, and no automatic second attempt at the Gmail drafts is made. Retrying is left to the user once the authentication problem is fixed. This is how failure handling is specified in the `/oc-status` skill of litigation-legal, a plugin in Anthropic's claude-for-legal GitHub repository.